The weekly report script of a physics-homework helper, which lets Claude run code to check calculations, crashes while uppercasing model names. One row has no name to uppercase, even though the query asked for a per-model breakdown.

This is expected behavior in Claude Platform's Usage and Cost Analytics API (beta). Listing a dimension in `group_by[]` doesn't guarantee that every row has a value for it. Rows without one show `null`, and code execution usage is such a case for `model`. In the Python SDK the value arrives as `None`, so give it a label:

```python
client = anthropic.Anthropic()

rows = client.beta.organization.analytics.usage.list(
    starting_at="2026-09-01T00:00:00Z",
    ending_at="2026-09-08T00:00:00Z",
    group_by=["model"],
)

for row in rows:
    name = row.group.model or "no model"
    print(f"{name.upper()}: {row.usage.requests}")
```

Any other grouped dimension deserves the same check, since it too is `null` on rows that lack a value.